**Worked Example: A Renewal Calendar and the Threads It Leaves**

Suppose a contracts manager has connected Claude to her Ivo workspace with the Ivo plugin from the Claude marketplace, and she wants a calendar of contract renewals.

She asks Claude to build one. The plugin includes a skill for this task, called renewal-calendar, which builds renewal calendars. Alongside the skill, the plugin gives Claude four tools for working with Ivo: GetRoomRows, GetRooms, PollPromise and QueryRepository.

Next she asks a follow-up question about one of the contracts, and Claude sends a query to Ivo. The reply comes from Ivo Assistant. The exchange is also stored on the Ivo side: the query and Ivo Assistant's reply are saved together as a chat thread in her Ivo workspace, and a value called chatId identifies that thread. Any further query is saved along with its reply in the same way.

The example involves three kinds of names that are easy to confuse. The name renewal-calendar belongs to a skill. QueryRepository, PollPromise, GetRooms and GetRoomRows are the names of tools. The name chatId refers to neither a skill nor a tool, since it is the identifier of a saved chat thread in the Ivo workspace.